**Anthropic SDK for Python: Python version requirement**

The Anthropic SDK for Python, the `anthropic` package that gives Python applications access to the Claude API, requires Python 3.10 or later. Its stated requirement is written as "Python 3.10+", which means version 3.10 itself and every newer release. An environment on Python 3.9 or an earlier version falls below this minimum.